`DefaultHttpxClient` takes the place of a raw `httpx2.Client` when you pass a custom `http_client` to the Anthropic Python SDK, and `DefaultAsyncHttpxClient` takes the place of a raw `httpx2.AsyncClient`. (`httpx2` is the API-compatible fork of `httpx` that the SDK uses for requests.) Choosing these two classes ensures that the SDK's default configuration, which covers settings such as timeouts and connection limits, survives your customization.

```python
from anthropic import Anthropic, DefaultHttpxClient

client = Anthropic(
    http_client=DefaultHttpxClient(
        proxy="http://my.test.proxy.example.com",
    ),
)
```